**Q: OK, so I've got embedding search working and BM25 working, each on its own. What do I gain by going further and combining their output?**

Merging gives your RAG (retrieval-augmented generation) pipeline both strengths at once: the semantic understanding of embeddings and the precision of keyword matching from BM25 (Best Match 25). The outcome is more robust search. In the Claude Academy course "Claude with Amazon Bedrock", merging is the next step once the semantic and lexical systems each work independently. Semantic search brings in conceptually related content, while BM25 catches exact terms such as the incident ID "INC-2023-Q4-011" that semantic search can miss.